Nadia sells and services commercial mowers. A friend looked at her draft bid and suggested adding a company philosophy paragraph, a page on why she beats competitors, and a nice photo of two people shaking hands.

The proposal-builder skill in Anthropic's Small Business plugin advises against all three. It says to avoid the standard proposal padding: no mission statement, no "why choose us" section and no stock photos of handshakes. Its reasoning is that owners in this segment win on being clear and being responsive, and a padded document undercuts both.

The skill also calls for plain language throughout, because small-business owners sell to people reading on a phone between jobs. Nadia's customer may be a groundskeeper checking her proposal from a truck, so her draft stays plain and the extras stay out.